**The "what not to do" list in outreach-composer**

Outreach-composer, a skill in Anthropic's small-business plugin, gives Claude six prohibitions. It must not write before learning the owner's voice. It must not open with flattery about the prospect's business, which the skill calls "the single clearest tell." It must not send a follow-up that says only "checking in," or merge a company name into a template and call it personalized. It must not send anything without explicit approval for that batch. Finally, it must not claim results the owner has not actually produced, since invented case studies in outreach are a serious problem.